When a construction-estimate tool fails to charge a contractor for Claude usage, its log line says only "refused, 403". The on-call engineer has nothing to pass along when the cause turns out to be invisible from the app's side.

For linked billing, a beta feature of Claude Platform OAuth on the Claude API, every refused request deserves two log fields: the whole `error.message` and the request ID. The header carrying the ID depends on the endpoint:

| Endpoint | Request ID header |
| --- | --- |
| `/v1/messages` | `request-id` |
| `/v1/chat/completions` | `x-request-id` |

One case breaks the pattern. A `401` for an access token has the `/v1/messages` error form and the `request-id` header on both endpoints, so the tool's `/v1/chat/completions` logger must read `request-id` for that refusal.